Scripted Claude Code work, meaning `-p` runs and Agent SDK runs, can hit denials when the server isn't performing auto mode's checks on the session. The same approval prompts or denials also turn up in plan mode whenever it relies on those checks. In general the way around them is to switch permission modes, and for `-p` and the Agent SDK specifically you can set allow rules and use `dontAsk` mode.